Two round trips per file are slowing down a university reading-list tool. Its Go code first sends a journal article to Claude, waits for a reply, and then sends a second turn asking for a short overview for students.

A single Claude API request is enough, because a user message can hold the document and the instruction together. In the Anthropic Go SDK, `anthropic.NewUserMessage` takes both content blocks: the document block, which carries the PDF, followed by the text block, which carries the question.

```go
b64 := base64.StdEncoding.EncodeToString(pdfBytes)

msg := anthropic.NewUserMessage(
    anthropic.NewDocumentBlock(anthropic.Base64PDFSourceParam{Data: b64}),
    anthropic.NewTextBlock("Summarize this document"),
)

response, err := client.Messages.New(context.Background(), anthropic.MessageNewParams{
    Model:     "claude-opus-5-6",
    MaxTokens: 16000,
    Messages:  []anthropic.MessageParam{msg},
})
```

The PDF bytes are base64-encoded before they go into `Data`. The model ID `claude-opus-5-6` selects Claude Opus 5.6.